**Q: Is there ready-made code for doing Contextual Retrieval in a Bedrock Knowledge Base, or do I write it from scratch?**

There is code to start from. The Claude Cookbook guide "Enhancing RAG with contextual retrieval" (September 13, 2024) comes with code from the AWS team for implementing a Lambda function that adds context to each document. It is located in `contextual-rag-lambda-function`, and the main function code is in `lambda_function.py`.

You deploy the Lambda function first. After that, you can select it as a custom chunking option when you configure an Amazon Bedrock Knowledge Base. AWS provided this code to make Contextual Retrieval, which improves retrieval by giving chunks added context, easier to use on Bedrock.